**Design note: network and pod restrictions in the cma-sandboxes chart**

The `cma-sandboxes` Helm chart in anthropics/anthropic-cli splits its restrictions between what the chart installs, what it checks, and what the operator supplies.

*Installed by the chart.* Each release includes NetworkPolicies, the Kubernetes objects that state which traffic pods may send and receive. They arrive alongside the `cma-dispatcher` Deployment, Service and RBAC and the `cma-sandbox` ServiceAccount, SandboxTemplate and SandboxWarmPool.

*Supplied by the operator.* The cluster needs a CNI (network plugin) that enforces NetworkPolicy, and the chart does not install one. The namespace is also the operator's job. It has to exist before the install and carry this label:

```
pod-security.kubernetes.io/enforce=restricted
```

*Checked at install time.* An empty `egress.clusterCIDRs` stops the installation. The single exception is a values file that sets `egress.clusterIsPrivate` to true:

```yaml
egress:
  clusterIsPrivate: true
```

The operator must therefore either list the cluster's address ranges or declare the cluster private. The reason for the rule is that the API endpoint should never end up reachable because someone omitted a value.

*Not configurable.* Outbound IPv6 traffic stays closed. The chart offers no setting that opens IPv6 egress, so no combination of values changes it.